Chelsey Susin Kantor, co-founder of brand.ai, described in Anthropic's case study on the company how slow traditional brand work had been at her previous employer. "At my previous company, we waited almost two years for our agency to create a brand book," she said. During that wait, by her account, exhausted teams worked around the clock across time zones, "armed with nothing but a logo and a name," trying to keep some thread of consistency. Brand.ai builds a brand management platform on Claude.